The internal-organization link in Enterprise Frontier Safeguards (EFS, in beta) is permanent. It joins the organization for staff use of Claude to the organization that carries customers' traffic, and it can't be undone, regardless of whether the internal organization was newly created or already existed. Once the link exists, changes in the Verification Portal can be made only by someone who is an admin of all the linked organizations.